Customer-managed encryption keys (CMEK) let you use your own Google Cloud KMS key on Claude Models on Google Cloud (Anthropic managed). Setup has three steps:

1. Ask your Anthropic account representative to turn on CMEK for the Anthropic organization that setup creates.
2. Open the Claude Console.
3. Create, add, verify, and attach the key by following the "Set up CMEK with Google Cloud KMS" guide. Its **Claude Platform** tab has the Claude Console steps.